Priya runs IT for a small robotics lab. Her engineers have Windows laptops, their code lives on a shared build machine, and they copy folders back and forth to work on it with Claude. She wants to know how a laptop would reach that machine directly.

Claude Desktop's SSH remote sessions fit this case. The remote machine is called the host, and a Windows device connects to it in one of two ways: through an OpenSSH client, or through the SSH client built into Claude Desktop. The settings for the SSH client apply to Windows devices too, so Priya chooses between the two with the `sshTransport` key. If she picks anything other than `builtin`, she checks the OpenSSH client requirements on each laptop and decides whether to allow saved passwords.